**My project thread hit the five-hour limit overnight. I assumed it was dead, but it picked up again by itself. Can I stop that from happening?**

Yes, and what you saw is the default. In Claude Code Projects (public beta), a thread or the project conversation that stops at your plan's five-hour or weekly usage limit waits, then continues on its own when the limit resets. To prevent it, open **Project settings > General** and turn off **Continue threads automatically when usage limits reset** before the reset happens. The setting covers the whole project, not a single thread. While it's off, you resume a thread or the conversation by sending it a message after the reset.